**Uploading a new build with the versions endpoint**

This Claude Enterprise Plugins API endpoint uploads a new version of a plugin:

```
POST /v1/organizations/plugins/{plugin_id}/versions
```

In a release pipeline, record the plugin's `latest_version_id` first, upload, and then check the new version's `content_scan`. Promotion, meaning making the build the served version, is fine when the value is `null` (no scan to check) or `completed` with `pass` or `warn`. On any other result, skip promotion for that run and keep the version's ID.